The later parts of the analysis documentation template in the `/validate-data` skill of Anthropic's Data Analyst plugin ask for reasoning alongside each item. Every assumption comes with why it is reasonable, every limitation with its potential impact on conclusions, and every key finding with supporting evidence. The template also asks for all SQL queries used, with comments, and for caveats the reader should know before acting.

```markdown
### Assumptions and Limitations
- [Assumption 1 and why it's reasonable]
- [Limitation 1 and its potential impact on conclusions]

### Key Findings
1. [Finding 1 with supporting evidence]
2. [Finding 2 with supporting evidence]

### SQL Queries
[All queries used, with comments]

### Caveats
- [Things the reader should know before acting on this]
```